**`CMA_PG_USER` in `.env`**

`CMA_PG_USER` is a variable that Docker Compose requires for self-hosted Claude Managed Agents. When the database and volume names aren't recorded in `.env`, Compose stops with `required variable CMA_PG_USER is missing a value`. The `keep-names.sh` script records those names, so run it again. During an upgrade, don't add `CMA_PG_USER` or other names by hand unless the script's error asks for them, and then add them to the old `.env`. With only that variable set, or with a wrong volume name, the stack starts with an empty database.